In-app AWS sign-in, the Claude Desktop on 3P approach in which Amazon Bedrock users authenticate through IAM Identity Center inside the app, runs its browser flow on the host, outside the sandbox. As a result, the flow uses the user's existing identity-provider session, along with any security keys or passkeys that are configured on the device.